A developer building a care-gap dashboard wonders whether he can drop one of the extraction rules in his setup. His use case seems simple, and requiring a quoted passage for every value feels like overhead.

He is working with clinical-note-extract, a skill in Anthropic's anthropics/healthcare repository that extracts structured records from clinical notes. The place to check is the skill's `failure-modes.md`. That file calls itself "the evidence catalog" and says to read it "when deciding whether a rule can be relaxed for a use case (usually: no)." The reason it gives is that each rule prevents a failure observed and measured in real chart-abstraction work. To decide, he finds the row for his rule. For Rule 5 (cite every value), the row shows what he would get back: values that a reviewer cannot verify without re-reading the whole note.